"The AI investment firm", Anthropic's guide, states the outcome of using Claude in compliance and legal in three parts. Compliance officers can focus on deciding cases instead of assembling them. Counsel can spend more of their time on negotiation. The firm itself has a record of its AI use.